A consulting firm has linked Claude Enterprise organizations for its London and Singapore practices. A developer writing a directory sync assumes each practice has its own "Analysts" group and plans to create and maintain the group twice, once per organization.

Groups don't work that way. They belong to the parent organization, the one that holds the linked organizations, and those linked organizations share them. The group scopes on an Enterprise Admin API key act on these shared groups, so their reach goes beyond the usual rule that a scope acts only on the organization where the key was created:

* `read:rbac_groups` reads groups and their members.
* `write:rbac_groups` creates, renames, and deletes groups, and adds and removes group members.

The sync should maintain one "Analysts" group. It needs both scopes if it compares membership before changing it, since the write scope doesn't cover read endpoints.